Priya runs IT for an architecture firm whose Macs use standard accounts without administrator rights. Whenever Claude Desktop has an update, designers get a dialog asking for an administrator's name and password, and she walks over to type hers. The firm runs Claude Desktop in a third-party (3P) deployment, and the app was put in `/Applications` from the `.dmg`.

That install method causes the prompt, and so does an install from an earlier `.pkg`. The fix for both is to deploy the `.pkg` of Claude Desktop 7.37095.0 or later over the existing install. Standard users then get automatic updates with no administrator prompt.

Two exceptions remain. On Macs that several people use, macOS can still ask. With a bootstrap server or the admin console, macOS can ask a user until the app has downloaded that configuration once for them.